**Decision guide: matching a need to a Claude Code feature**

Four requests come up around Claude Code, Anthropic's tool for coding with Claude, and each one points to a different named capability.

**"I want code examined for security problems without doing it all by hand."** The match is automated security reviews, which Claude Code offers. The word "security" in the request is the signal, and the word "automated" in the feature's name answers the second half of it.

**"I heard there is a Code Review feature. Does it belong to Claude Code?"** It does. Code Review, written with capital letters, is the name of a feature for Claude Code, and it is something that you set up. The Claude Help Center gives Code Review and automated security reviews separate articles, so it helps to establish which of the two a person means when they say only "review."

**"I need to see how Claude Code is being used."** Usage analytics are available for Claude Code. This request concerns use of the tool itself, whereas the two review features concern code.

**"I have a question about the model settings."** Claude Code supports model configuration. A model is the underlying version of Claude that does the work, and model configuration is the topic under which such settings fall.

In short form, security maps to automated security reviews, the feature with a setup step is Code Review, measurement maps to usage analytics, and model settings map to model configuration.